# Change-request template: freeing a host for a Bundle credential

Fill in this form when the Claude Tag API (beta, Claude Enterprise organizations) refuses a credential because of something else configured for the same host. Bundles hold credentials and also domain entries, which allow or block hosts.

**1. Which code came back?**

- `credential_host_in_use` (`409`): a read-only credential in the Bundle covers the host. Go to part 2.
- `credential_host_restricted` (`400`): a domain entry blocks the host or holds it for approval. Go to part 3.

In both cases, close the request if the host can simply be dropped.

**2. Read-only credential.** Record the ID from `error.details.credential_id`, and have the host removed from that credential in claude.ai. Don't attempt it by API: updating or deleting a read-only credential returns `credential_read_only` (`400`).

**3. Locating the domain entry.** Mark where it was found, searching in this order:

- [ ] The API, by listing Bundles and reading each one's domain entries for a matching block entry (approval entries look like block entries)
- [ ] claude.ai, which is needed because the API doesn't list Bundles that Claude Tag manages
- [ ] Neither, so the question went to the Anthropic account team

**4. Safety.** State why lifting the block is safe in every place where the entry's Bundle applies. Without that, leave the entry alone.

**5. The edit.** List the hosts that must remain blocked. These become the entry's hosts, in place of any wildcard that covers yours. An empty list means deleting the entry. Should the API refuse the edit, carry it out in claude.ai.